**I already saved my custom connector in Claude Tag. Is it too late to limit which kinds of requests the credential can be used for?**

It isn't too late, provided the credential has an allow rule. Where it does, you can narrow the credential after saving by HTTP method and by path.

Open the connector's page in Claude Tag, find the credential's row, and choose **Edit** from that row's menu. That brings up the **Edit connection** dialog, where the method and path limits are set. Keep in mind that a connector added from the **Claude's connectors** tab for a new host is already on in every workspace and channel after saving, so this edit comes after it has gone live.